Buy or build? For AI agents, 47% of organizations did both, purchasing off-the-shelf solutions while also building internally with APIs or developer toolkits. Enterprises chose this hybrid route most (54%), followed by mid-market companies (47%) and startups and SMBs (33%). Pre-built agents were the route for 21%. The 20% that built their own, with APIs, open-source models or toolkits needing coding expertise, skewed small: 25% of startups and SMBs, 20% of mid-market companies, 18% of enterprises. The data comes from the 2026 State of AI Agents Report by Anthropic.